**Full access** is one value of Claude Tag's **How should Claude work in channels with guests** setting, and it has a ceiling in Slack Connect channels, which are channels your Slack workspace shares with another company. Claude's access in those channels is capped at channel-only access. Choosing **Full access** makes Claude answer there, but with exactly the limited access that the **Channel only** value gives it.